Emergent reasoning, agentic automation, planning and orchestration each arrived as a wave of model capability that forced one company to fully re-architect its platform. Its Head of Applied AI said the platform could not have had those capabilities without a willingness to scrap the existing architecture and "go agent native," and that six months earlier he would have described the architecture in a fundamentally different way. The company is Harvey and the speaker was Niko Grupen, at a Code with Claude event in May 2026, as reported in "The Claude Code guide for startups."